A team that runs on Claude Platform on AWS and wants to automate organization management relies on the credentials of that platform. The same holds for a team on Claude Models on Google Cloud (Anthropic managed). In both cases the platform's credentials take the role otherwise filled by an Admin API key, the key type used for organization management and reporting.